The sample firm reminder in the invoice-chase skill, part of Anthropic's Small Business plugin, opens its subject line with the words "Past due notice". After that phrase come three details in order: the invoice number, the amount owed and the number of days overdue. For the made-up customer in the example, the full line reads "Past due notice: Invoice #1038 — USD 450 (47 days overdue)".